**What reasoning is readable after switching back from a fallback**

A conversation on Claude Platform may start on one model, move to a fallback model after a refusal, and later return to the original. At that point the originally requested model can read the reasoning from both sides: what it produced itself and what the fallback model produced. This doesn't hold for every combination, because certain model pairs work only on particular cloud platforms. Those platforms are listed in the Claude documentation on Preserved thinking, the place to check for the exception.